The `budget` object caps what each run of a scheduled deployment can spend in Claude Managed Agents (beta header `managed-agents-2026-04-01`). Its shape matches a session's budget: `{type: "limit", max_list_cost: {amount, currency}}`. The `amount` is a string counted in cents, so `"500"` is $5, and `USD` is the only currency accepted. A $25 cap per run is written as:

```json
{
  "budget": {
    "type": "limit",
    "max_list_cost": { "amount": "2500", "currency": "USD" }
  }
}
```